A cell reading `67% (2/3)` in a hillclimb eval report says that two of three repetitions passed a binary (pass or fail) metric. Metrics with float values are summarized differently, in the form `mean ± sd`. The percentage with its fraction is the rep-level pass rate, and the hillclimb renderer uses it for binary metrics when cases have been repeated, the condition written as `reps > 1`.